**Can an MCP tool mark who a piece of its output is for, or how important it is?**

Yes, through optional annotations. In the Model Context Protocol (MCP) specification version 2026-07-28, every content type in a tool result (text, image, audio, resource links and embedded resources) can carry an `annotations` object with metadata about audience, priority and modification time. The format is the same one that MCP resources and prompts use, so tool results need no separate format. This image item is annotated for the user:

```json
{
  "type": "image",
  "data": "base64-encoded-data",
  "mimeType": "image/png",
  "annotations": {
    "audience": ["user"],
    "priority": 0.9
  }
}
```

A fuller example with all three fields is `"annotations": {"audience": ["user", "assistant"], "priority": 0.7, "lastModified": "2025-05-03T14:30:00Z"}`.